# How to create a Workspace on Google Cloud (Anthropic managed) with curl

Create Workspace (`POST /v1/organizations/workspaces`), one of the Claude API's beta organization endpoints, adds a new Workspace to an organization. These steps send that request through the Anthropic-managed offering on Google Cloud, using curl and the `gcloud` command.

1. Put your Google Cloud project in the environment variable `ANTHROPIC_GOOGLE_CLOUD_PROJECT`. The shell inserts that value into the URL path, directly after `/v1/projects/`.
2. Keep the location segment of the path as `locations/global`.
3. Address the request to `https://claude.googleapis.com/v1/projects/$ANTHROPIC_GOOGLE_CLOUD_PROJECT/locations/global/claudeOrganization/invoke/v1/organizations/workspaces`.
4. Attach three headers. `Content-Type: application/json` describes the body, `anthropic-version: 2026-10-21` is the version header, and `Authorization: Bearer` carries the token printed by `gcloud auth application-default print-access-token`.
5. Supply the JSON body. The `name` is 1 to 255 characters long. The optional `display_color` is a hex color code, written as `#` followed by six hex digits, that represents the Workspace in the Anthropic Console.

Assembled, the command looks like this:

```bash
curl https://claude.googleapis.com/v1/projects/$ANTHROPIC_GOOGLE_CLOUD_PROJECT/locations/global/claudeOrganization/invoke/v1/organizations/workspaces \
    -H 'Content-Type: application/json' \
    -H 'anthropic-version: 2026-10-21' \
    -H "Authorization: Bearer $(gcloud auth application-default print-access-token)" \
    -d '{
          "name": "Workspace Name",
          "display_color": "#6C5BB9",
          "tags": {
            "env": "prod",
            "team": "platform"
          }
        }'
```

The `Authorization` line uses double quotes so that the shell runs the `gcloud` command and substitutes its output, while the other two headers are fixed strings in single quotes. This body leaves out `data_residency`, so the Workspace receives the defaults: `workspace_geo: "us"`, `allowed_inference_geos: "unrestricted"` and `default_inference_geo: "global"`. The `workspace_geo` value, the region where Workspace data is stored, cannot be changed after creation.